**Is there a fixed number of experiments in a measured latency search on the Claude API, or does it run until someone gets tired of it?**

Neither. A measured latency search, which weighs many speed changes against each other on an eval, ends on one of four conditions. The plan can be complete: each lever in it has been measured, and both the model, effort and thinking sweep and the combinations of changes have run. The speed target can be met; a user who is present is told and asked whether to continue, with stopping recommended, while an unattended search simply stops looking. The money or time left can shrink to the amount held back for the final re-run. Or the user can call a halt.